**Q: One of our organizations needs a few more seats. What are the steps in Claude for government, and how long until the change kicks in?**

Open the **Seats** page in the tenant admin portal, find the organization's name, and edit the number fields beneath it. Then click the **Save** button for that organization. There is no waiting period, because the new allocation applies immediately. The save can be refused, for example when the billing account's organizations would together exceed the pool for a seat tier, or when you cut a tier below the number of people already seated on it in that organization. If you see **Managed by** instead of number fields, the named organization's Primary Owners handle that account's seats.